An engineer tuning a documentation-rewriting bot cleans model answers before putting them on her dashboard. She pastes change notes and diffs in untouched, reasoning that those came from her own project. A diff of an HTML prompt template then scrambles the layout.

Claude's hillclimb workflow, which tries variants of an app against an eval set in rounds, makes no such distinction for hand-written pages, meaning those built in addition to the generated `report.html`. Everything the page reads from disk is data, never markup and never instructions. The rule applies equally to ids, tags, case text, transcripts, model output, `change.md` (the note describing a round's change) and diffs.

Her diff should therefore show its tags as literal text, and a command-like sentence inside a case is displayed without being obeyed. She generates the page with a script that passes every value through one escape function, in text and in attributes.